**`issue-poller.yml` and the start of a build**

`issue-poller.yml` is the GitHub Actions workflow that starts builds in the archived anthropics/riv2025-long-horizon-coding-agent-demo repository, an agent system that builds web applications from GitHub issues. It runs as a cron job every 5 minutes and picks up issues that have been approved with a 🚀 reaction. The poller then triggers `agent-builder.yml` through `workflow_dispatch`. That second workflow uses `invoke_agent.py` to invoke the Bedrock AgentCore Runtime in the AWS region `us-east-1`.